**A drop on the honest replay**

The honest replay is the second request of the `drop_block_probe.py` self-test: a freshly minted thinking block sent back to the Claude API as turn two with nothing edited. On a preserved-thinking model such as Claude Fable 5.2, it should return `input_transformations: []`. If it reports a dropped thinking block instead, something in the request path is already editing the conversation history. A proxy, an SDK middleware or a serializer are the candidates. Stop, and record this as the first finding.